Getting a repository's `CLAUDE.md` in front of Claude in Slack takes two steps: the repository must be granted, and the request must name it. Claude loads the file once cloning has finished. Referencing the file from standing guidance with `{{include:...}}` doesn't work, since Claude receives those characters literally. The reason is the format of the custom instructions field in Claude Tag, which is plain text with neither includes nor templates.